**My chat on Claude Haiku 5.5 keeps growing, though most of the history is cached. When it passes 100k tokens, does caching keep me on the cheap tier? And do earlier turns get rebilled?**

No on both counts. Claude Haiku 5.5 charges higher prices for prompts over 100,000 tokens, and it makes that decision for each request separately.

Suppose one request has a 95,000-token prompt and the next has 105,000 tokens. The second pays the higher prices, even if part of its prompt is a cache hit, meaning content retrieved from the prompt cache. The first request keeps the prices it was billed at. Crossing the threshold later in a conversation does not change charges for requests you already made.